Adding an RPC method to the Model Context Protocol (MCP), introducing a capability negotiation field, altering a transport or removing a protocol feature all call for the same design document. So do breaking backward compatibility, changing message formats or schema structure, defining an interoperability convention supported outside the core specification, and changing governance or process. Proposals that are controversial or have several plausible designs, like reworking authorization, belong in this group too. In each case the contributor writes a Specification Enhancement Proposal (SEP).